A routine update can decide whether an older endpoint keeps receiving events during a key problem. Take one created before the default workspace's key took effect. Any update encrypts its `name` and `description` with your key, even though the signing secret is still under Anthropic's key. If Anthropic later can't use your key, deliveries of all event types to that endpoint fail. In Claude API organization webhooks (beta), such an endpoint is said to depend on the customer-managed encryption key.